Key dates and missing documents in a client's immigration paperwork can be surfaced in a plain-language first read by Mobile Pathways' Immigration Papers Reader, an artifact in Anthropic's Claude for Legal gallery of interactive tools. Defense teams who need a charge's sentencing range, public data on typical outcomes in such cases, and standard release playbooks can turn to another artifact in that gallery. It is limited to New York, was built by Zealous, and is called Criminal Charge Reality Check.